An engineering manager named Aiko lists three chores she wants automated: a nightly dependency review that must run even when her laptop is shut, a weekly tidy-up of files on her own disk, and a quick watch on a build this afternoon while she is already working with Claude.

Claude Code has three ways to schedule recurring or one-off work, each with a customizable schedule, and her chores map onto them one to one. Cloud tasks suit work that should run reliably without her machine, so the nightly review goes there. Desktop tasks are the choice when local files and tools are needed, which fits the weekly tidy-up. The `/loop` command is for quick polling during a session, so it handles this afternoon's build:

```text
/loop 5m check whether the build finished
```